**If `query()` fails, do I lose the cost data?**

*New to the Claude Agent SDK. When my one-off query errors out, an exception ends the loop. Have I missed the cost by then?*

Usually not. A single-shot `query()` yields its error result first and only then throws (TypeScript) or raises (Python). Error results carry cost data as success results do, so your result handler has already seen it. Wrap the loop in try/catch or try/except:

```python
from claude_agent_sdk import query, ResultMessage

async def main():
    try:
        async for message in query(prompt="Summarize this project"):
            if isinstance(message, ResultMessage):
                print(f"Running total: ${message.total_cost_usd or 0}")
    except Exception as error:
        print(f"Session ended with an error: {error}")
```

The exception is a connection or process failure, which yields no result message at all. The final result of a session crash may also have its cost fields zeroed.